**`served_version_id`: valid values and the errors for invalid ones**

`served_version_id` is required on `POST /v1/organizations/plugins/{plugin_id}` in the Claude Enterprise Plugins API, and no other field can be updated. The endpoint answers `400` when the field is absent or `null`, when the body has any extra field, or when the value is `latest` or lacks the `pluginver_` prefix. An ID that is not a version of this plugin gives `404`, so take IDs from the plugin's versions list. A member-owned plugin gives `403`.

```json
{"served_version_id": "pluginver_01Jd5sK2nQ8wE4rT6yU1iO3p"}
```